An empty string in Go, `Optional.empty()` in Java, `nil` in Ruby and `None` in Python or Rust all stand for the same `null` in the queue stats of self-hosted Claude Managed Agents (beta). It means the queue holds neither an unclaimed item nor a claimed item awaiting acknowledgment. When either kind is present, the field contains the timestamp of the oldest one, which tells you how long it has been waiting. That field is `oldest_queued_at`, returned by `GET /v1/environments/{environment_id}/work/stats`.